Halfway through building a browser extension with an AI pair programmer, the user's history gets summarized. The next thing the user types is a request for error handling, and the developer of the tool is unsure whether to start a fresh conversation.

No fresh start is needed. Under threshold compaction, the beta feature in which the Messages API summarizes older context once input tokens reach a trigger, the same `messages` list keeps growing. After the response carrying the `compaction` block is appended, the new user message goes in, and the call is repeated with the same beta header and edit. In Python with Claude Opus 5.6:

```python
messages.append({"role": "assistant", "content": response.content})
messages.append({"role": "user", "content": "Now add error handling"})

response = client.beta.messages.create(
    betas=["compact-2026-01-12"],
    model="claude-opus-5-6",
    max_tokens=16000,
    messages=messages,
    context_management={"edits": [{"type": "compact_20260112"}]},
)
```

Both `betas` and `context_management` appear again on this follow-up request.